Whether earlier rounds of tuning a Claude-powered app still count after a grader fix depends on what the corrected grader does to the results. Work may continue as before when the same variant stays on top and remains as far ahead of the baseline it started from. Establishing that takes a count of cases whose grade changed and a look at the variant ranking. In eval hill-climbing, this comparison of old and new grades must precede overwriting the old ones.